A theater group's developer logs each action Claude takes on the seating system, along with who runs the tool. Her Python code reads `block["tool_info"]` everywhere and raises `KeyError` on about half the traffic.

She is building an AI security server for Inference hooks, which only Claude Enterprise organizations can use. A `tool_use` block has `id` (the identifier its matching tool result references), `tool_name`, and `input`, the arguments the model passed. The `tool_info` object, which says who runs or provides the tool, appears only on a tool call frame: the request sent before tool calls run, in organizations with **Validate tool calls** on. Elsewhere it is left out, and it is never `null`.

```python
if block["type"] == "tool_use":
    record = (block["id"], block["tool_name"], block["input"])
    info = block.get("tool_info")  # tool call frames only
```

The `id`, `tool_name`, and `input` fields can be `null` when unknown.